# The files that mcpdod keeps in its daemon directory

In MCP Inspector v2, `mcpdo` keeps MCP connections open between commands by handing them to a background daemon called `mcpdod`. The daemon starts automatically the first time a command needs it, and it writes four files of its own: `mcpdod.sock`, `mcpdod.lock`, `mcpdod.token` and `mcpdod.log`. All of them sit in one place, the daemon directory. That directory is taken from `MCP_INSPECTOR_DAEMON_DIR` if set, then from `MCP_STORAGE_DIR`, and otherwise defaults to `~/.mcp-inspector`.

Permissions are uniform. The directory has mode `0700`, and each of the four files has mode `0600`. On Unix this keeps other non-root users away from the daemon, although root and any process running under your own account can still reach it.

Two of the files concern how the process is reached and how many copies can run. `mcpdod.sock` is the IPC (inter-process communication) socket that `mcpdo` commands use to talk to the daemon. It exists only on Unix, meaning macOS and Linux. Windows uses a named pipe, `\\.\pipe\mcp-conn-<hash>`, so no socket file appears there. `mcpdod.lock` is the single-instance lock, and its content is the daemon's pid (process ID). When two commands try to start a daemon at the same moment, this lock lets exactly one of them win. A lock left by a dead daemon is reclaimed, while a live daemon is never taken over.

The other two files hold data: `mcpdod.token` contains the bearer token that authenticates commands, and `mcpdod.log` collects the daemon's stderr.